**A storage check failed on my customer's bucket. How do I tell what went wrong?**

Read the failed check itself. In the Claude API's Google-managed data controls object (`BetaGoogleManagedDataControls`, beta, header `google-managed-data-controls-2026-09-01`), which holds a user profile's key and bucket settings for Claude on Google Cloud's Agent Platform, every entry in a region's `failed_checks` array is a `BetaGoogleManagedStorageFailedCheck` with three fields. `check` identifies which check failed, such as `label_mismatch` or `grant_mismatch`. `message` explains what failed and, when the end customer is able to fix it, what they should change. `role` names the kind of access of the Anthropic account involved, or is `null` if the check isn't about such an account. Anthropic may add new `check` values.